**If I contribute to Claude for Legal, am I on the hook for supporting my code afterward?**

No. Section 6 (Support and Warranties) of the Individual Contributor License Agreement v2.2 for Anthropic's Claude for Legal project says contributors are not expected to provide support for their Contributions, except to the extent they want to. The agreement is the file CLA.md in the anthropics/claude-for-legal GitHub repository, and a Contribution there means original work you intentionally submit to Anthropic, PBC for inclusion in, or documentation of, its products. Section 6 lists three options in one sentence: "You may provide support for free, for a fee, or not at all." Helping at no charge, charging for help, and giving none are all permitted.